Anthropic stood out to Syracuse University for two reasons, according to Chief Digital Officer Jeff Rubin. The first was the quality of its models. The second, which he called perhaps more important, was mission alignment with higher education: Rubin pointed to Anthropic's high ethical standard, its safety and its values as matching what the university wants to do. He added that "from the beginning, Anthropic looked at us as a partner, not a customer."